Setting `strict: true` on a tool keeps its arguments valid against the tool's schema when a Claude API response has `stop_reason` equal to `tool_use`. This holds under `tool_choice` `{"type": "auto"}` on models that reject forced tool use: Claude Fable 5.1 and 5.2, Claude Mythos 5.1 and 5.2, Claude Opus 5.5 and 5.6, and Claude Sonnet 5.5 and 5.6. Pairing `strict: true` with `tool_choice` `any`, which requires at least one tool call, is a pattern only for models that support forcing, such as Claude Opus 5.